**Letting a mod finish before a `claude -p` or SDK run exits**

A `claude -p` run or an SDK run can reach its exit while a Claude Code mod, the extension code in a plugin, still has work in progress. If the mod has registered that work, the run holds for as long as 30 seconds and no more. Registration is done with `$.session.waitUntil`, which first appeared in version 2.1.333, dated November 30, 2026.